For insights on the Spanish real estate market inside Claude, the Claude marketplace lists a plugin whose insights come from Fragua by Atlas Real Estate Analytics. That plugin is named Fragua Data Spain. Its listing describes it in one line, "Spanish real estate insights from Fragua by Atlas Real Estate Analytics," and provides an "Add to Claude" link for adding it.